**Local settings turned off after a machine policy change**

If local settings switch off in Claude Desktop on a Windows or Linux computer soon after the machine policy was edited, check the app's version against the keys the policy contains. An app version released before the update-channel setting existed may reject a policy that names it, and turning off local settings follows that rejection. The key in question is `releaseChannel`, which third-party (3P) deployments use to choose between the `stable` and `staggered` channels.